A QA engineer named Tomás keeps registering fake users on his company's web app. For each one he needs an address to type into the form and then the verification code that comes back. Sometimes nothing arrives at all, and he has no idea where it went.

The Claude marketplace listing for the Proxy Mail QA plugin describes three things that fit his routine. The plugin gives him a test email address. It returns the code or link the moment the email arrives, and the listing states that it never returns the rest of the email. It also explains why an email didn't come. Tomás should therefore expect the code or the link only: according to the listing, the remaining content of the message is not part of what comes back.